**Briefing: Tools, Purchasing and Connectors in the Katana Cloud Inventory Plugin**

**Subject.** Katana Cloud Inventory, which is inventory management software for product businesses, appears among the plugins in the Claude marketplace. Its listing offers a way to handle inventory, orders and production in Katana from within Claude. The listing says this work happens on live data and requires no switching between apps.

**Tools.** Ten tools are named on the listing:

1. `analytics-query`
2. `analytics-tables`
3. `api-read`
4. `api-write`
5. `get-endpoint`
6. `get-guide`
7. `list-endpoints`
8. `report-feedback`
9. `search-endpoints`
10. `search-help-center`

**Purchasing.** One key feature is headed "Plan purchasing." As the listing describes it, a user gets sales speed and days of cover for a brand or supplier, and then the purchase order ready to create. Sales speed is how quickly goods sell, and days of cover is how many days the stock is expected to last. The figures come first and the purchase order follows.

**Other systems.** Katana is not the only connection in the picture. Under "Work across your tools," the listing says that a user can combine Katana with the connectors for their store, their accounting and their team chat. A connector links Claude to an outside service.

**Scheduling.** The same feature covers recurring work. According to the listing, checks and updates can be run on a schedule.